`prewarm()` sessions changed their message order in version 0.3.347 of the Claude Agent SDK for TypeScript. Once such a session is claimed, it delivers messages from other sessions after its first turn begins. The release ended delivery of those messages ahead of the session's prompt, so the prompt now comes before them.